**Three outcomes, not two**

Hannah builds the settings screen of a scheduling app, where users see a badge beside each connected tool. Her first design has a green badge and a red one, driven by a test of the user's stored MCP login.

The test she needs is the Claude API beta endpoint `POST /v1/vaults/{vault_id}/credentials/{credential_id}/mcp_oauth_validate`, which probes an MCP OAuth credential in a vault against its configured MCP server. The top-level `status` field of the response is the overall verdict, and it takes one of three values: `"valid"`, `"invalid"` or `"unknown"`.

Only `"valid"` earns the green badge, because it means the credential successfully authenticated against its MCP server. Hannah adds a third badge for `"unknown"`, where the probe could not tell whether the credential works, and keeps red for `"invalid"`.